OpenTelemetry tracing on Claude Platform covers Messages API requests, tool uses and Managed Agents sessions, and its spans have two origins. In SDK tracing, the Anthropic SDK emits a span in your application for each request it sends and each tool that its tool runner runs. In API tracing, the Claude API sends spans to your observability platform for each model request and tool use that the API runs.